**The Telemetry & updates page**

**Telemetry & updates** is a page in the Enterprise Admin Console. For Claude Desktop on third-party (3P) apps that receive their configuration from the console, it is where administrators switch the telemetry categories on and off. Those categories include essential telemetry, which covers crash, error, and performance reports, and non-essential telemetry, which covers product analytics. Whether the keys of a managed profile also apply on a device that uses the console is a separate question to check.